Knowing which Vault projects and knowledge sources can be accessed is a need that Harvey's integration with Claude addresses directly. For this, the Harvey MCP server exposes discovery tools, meaning tools that list what is available. Vault projects are listed by the tool named List Vault Projects, while knowledge sources are listed by List Knowledge Sources.